Status 403 or 400 in response to a message sent to a Claude Managed Agents session with async tools (beta) can come from how the request authenticated. Moving the send into your own application resolves this case. Two kinds of credential trigger it: those Anthropic issued to the agent's environment and those Anthropic restricted to a single session. Neither can be used to send a `user.message` event.